One person can end up with two accounts in your product if sign-in is split across two OAuth apps or moved from one to another. To avoid this with the beta feature for signing in with Claude, stay on a single production app for as long as the integration exists. The cause is the user identifier, `sub`, which differs from app to app even when the person is the same.